**My MCP server got a message that's valid JSON, but the `method` field is missing. Which error code do I send back?**

Send -32600, which the Model Context Protocol (MCP) specification version 2026-07-28 calls `InvalidRequestError`. It tells the sender that the message is not a valid request object: its structure breaks the JSON-RPC 2.0 requirements for a request. A missing required field such as `jsonrpc` or `method` qualifies, and so does one of those fields holding the wrong type, for example a `method` that is a number instead of a string. Text that cannot be parsed as JSON at all gets a different error, `ParseError` (-32700).